SEP-2575, "Make MCP Stateless" (created 2025-06-18, status Final), unbundles the initialization handshake of the Model Context Protocol (MCP). The original handshake mixed protocol negotiation and capability discovery in one complex interaction. The proposal replaces it with discrete, single-purpose RPCs and assigns each concern a place:

- Discovery is handled exclusively by `server/discover`.
- Capabilities are handled per request, through the `_meta` field or the `subscriptions/listen` RPC.

Protocol changes made after the SEP was finalized appear in the current MCP specification and its changelog, not in the SEP.